Anthropic's sample prompt for complex research gives Claude's latest models (current models include Claude 4.6 and later and Claude Haiku 4.5) a structured method:

```text
Search for this information in a structured way. As you gather data, develop several
competing hypotheses. Track your confidence levels in your progress notes to improve
calibration. Regularly self-critique your approach and plan. Update a hypothesis tree or
research notes file to persist information and provide transparency. Break down this
complex research task systematically.
```

Working this way helps Claude move through large corpora methodically and critique its findings iteratively. The hypothesis tree or notes file persists information and provides transparency.